**The 100-checkpoint window in Claude Code**

One hundred is the number of recent restore points in a Claude Code session that have file snapshots kept for them. A new restore point appears each time a prompt of yours starts a turn, so a long session with many turns can move past that count. What gets recorded are the changes that Claude's file editing tools make. These restore points are checkpoints, and the automatic tracking that produces them is called checkpointing.